Running short of time before property class, Dele is tempted to skip the assigned opinion and rely on a practice tool to get through any questions. The cold-call-prep skill in the Law Student plugin (anthropics/claude-for-legal) is not built for that. It describes itself this way: "Not a replacement for reading the case. A test that you actually did."

The skill's stated reasoning is that cold-calling, where a professor questions a student without notice, "lives or dies on preparation." The professor has read the case dozens of times and knows the questions, while the student has read it once. The skill aims to narrow that gap by predicting likely question patterns, drilling the student on them and surfacing what has not been locked in. Dele still has to read the opinion first.